Two months after giving his staff Claude, the managing partner of a small consultancy wants to know how much it is being used. His office manager has been collecting this by hand, sending a survey every Friday and tallying the replies in a spreadsheet. Half the team forgets to answer.

Claude provides usage analytics for Team and Enterprise plans, so an organization on either of those plans has a product feature to consult in place of a survey. The office manager should confirm that the consultancy is on a Team or Enterprise plan, then read the Help Center article "Usage analytics for Team and Enterprise plans." Claude Academy lists that article among the admin references on its "Set up and govern Claude" page.